**`x-should-retry`: precedence over the HTTP status in the Anthropic Java SDK**

`x-should-retry` ranks above the HTTP status when the Anthropic Java SDK decides whether to repeat a Claude API request. The header carries `true` or `false`, and when a response includes it, the SDK follows that value instead of the status code. Responses without the header are judged by the usual list of retried statuses: 408, 409, 429 and 5xx.